Someone who wants Claude to work directly inside an open PowerPoint file, whether to check brand compliance, to place bios, tombstones and library slides into it, or to produce new slides, can find a plugin for that in the Claude marketplace. It is called auxi, and it reaches the presentation by way of the auxi add-in running in PowerPoint.